Two skills for backlinks (`semrush-backlink-audit` and `semrush-backlink-gap`), two for keywords (`semrush-keyword-gap` and `semrush-keyword-research`), one for on-page ideas (`semrush-on-page-opportunities`) and one for API budget planning (`semrush-api-budget-review`) add up to six. Those six are the entries under the "What's included" heading of a Claude marketplace plugin for planning Semrush SEO workflows, named Semrush Skills - Automations.app.